An instructor preparing a live coding demo wanted a Claude Code session with no slash commands available, and on other days she wanted to switch one of her connected MCP (Model Context Protocol) servers off and back on without fuss. Claude Code 2.0.60, released December 6, 2025, covered both wishes. It added the `--disable-slash-commands` CLI flag, which disables all slash commands:

```
claude --disable-slash-commands
```

The same release enabled two commands for quickly toggling MCP servers from inside a session:

```
/mcp disable [server-name]
/mcp enable [server-name]
```

The two features suit different sessions. Because the flag turns off every slash command, and `/mcp enable` and `/mcp disable` are slash commands themselves, she would use the flag for the demo and the `/mcp` commands in her ordinary sessions.